**Q: Do advisor calls get the cached rate too? I'm building a spreadsheet that copies the accounting in Anthropic's coding benchmark.**

Not in that accounting. On Anthropic's internal agentic-coding benchmark, a call to the advisor (the second model that the main model consults) uses no prompt cache and is priced from its recorded tokens.

Requests in the agent loop are treated differently. For each one, the prior prompt is priced as a cache read and the new tokens as a 5-minute cache write, using the runs' own usage records. Your spreadsheet needs three lines: loop cache reads, loop 5-minute cache writes, and uncached advisor tokens.

Use list prices throughout, and look up the cache-read price for each model, since it differs by model. The benchmark reports cost per attempt, and the method mirrors how a customer's organization is metered.